**Questions and answers: checking a scheduled agent in Claude Managed Agents**

*An agent is supposed to produce a report every weekday morning. Which object holds its schedule?*
The deployment holds it. In the Claude API's Managed Agents beta, a deployment is a configured instance of an agent, binding it to an environment, credentials, initial events and an optional schedule so that it can run autonomously.

*How do I see that configuration?*
Call Get Deployment, `GET /v1/deployments/{deployment_id}`, which retrieves that single deployment.

*What does the schedule look like?*
A sample response shows this object:

```json
{
  "expression": "0 9 * * 1-5",
  "timezone": "America/Los_Angeles",
  "type": "cron",
  "last_run_at": "2026-03-16T16:00:09Z",
  "upcoming_runs_at": ["2026-03-17T16:00:00Z", "2026-03-18T16:00:00Z"]
}
```

Its `type` is `"cron"`, and the `expression` stands for 9:00 on weekdays.

*Why do the timestamps say 16:00 when the expression says 9?*
The timestamps end in `Z`, meaning UTC, while `timezone` is `America/Los_Angeles`. On those March dates, 9:00 in Los Angeles is 16:00 UTC.

*Which fields show the last and next runs?*
A single timestamp in `last_run_at` marks the last run, and the `upcoming_runs_at` array lists the coming ones.

*Where is the instruction to the agent?*
Look in the `initial_events` array. The sample's one entry is a user message event:

```json
{"type": "user.message", "content": [{"type": "text", "text": "Compile yesterday's orders into report.md."}]}
```

The event's type is `user.message`, and the wording sits in a `text` block inside its `content` array.